A catering company's quoting agent fetches the event brief once, with headcount and menu preferences, then makes dozens of price lookups. Late in the session it quotes for the wrong number of guests, because the brief was removed along with the old lookups.

The removal comes from tool result clearing, the `clear_tool_uses_20250919` strategy of context editing on the Claude API (beta, header `context-management-2025-06-27`). Its `exclude_tools` option takes a list of tool names whose results are never cleared. Naming the brief tool there fixes the symptom, shown here in Python:

```python
context_management={
    "edits": [
        {
            "type": "clear_tool_uses_20250919",
            "exclude_tools": ["get_event_brief"],
        }
    ]
}
```

Java and PHP spell the option `excludeTools`, while C# and Go use `ExcludeTools`. The protection has a price: results from an excluded tool stay in the conversation and go on occupying context for the rest of the session.